**Q: I'd like to detect config drift by watching `updated_at` on our Claude Tag Slack workspace resource. A newer timestamp means somebody edited a setting, correct?**

Not necessarily. On the Anthropic Terraform provider's `anthropic_beta_claude_tag_slack_workspace` resource, the read-only `updated_at` attribute is the time Claude Tag's record of the workspace last changed. It does move on every change to a setting. It can also move when something changes that no API response holds, so a later value tells you to read the workspace again, not that a setting changed.

There is a gap in the other direction too: attaching or detaching a Bundle does not by itself move `updated_at`. Treat a newer timestamp as a prompt to reread the workspace and compare its settings.